**Q: How do keyboard shortcuts get expressed in the Claude Messages API's browser toolset? Say I see a call that selects everything, or one that hits delete several times.**

Both come through the `key` action, which presses a single key or a key chord (modifier keys held together with another key). Two separators control the meaning. A "+" combines modifiers with a key, as in "ctrl+a" or "cmd+shift+p". A space puts presses in sequence, so "Backspace Backspace Delete" is three presses, one after another.

Common key names are supported, including "Return", "Tab", "Escape" and "BackSpace". The call arrives as a `BrowserKeyToolUseBlock` with `name: "key"`, `toolset_name: "browser"` and an input of type `BrowserKeyInput`.